Reports by project and project tag in the Usage and Cost Analytics API (beta, for Claude Enterprise organizations with access to project tags) don't guarantee that a past month's figures are settled. The total for a project or a tag value can change later, even when the month's rows add up, and there is no fixed date that makes it final. Keep a saved copy of each month's report, then request that month again later and compare the rows.